`CLAUDE_CODE_AUTO_MODE_SERVER` is a Claude Code environment variable that controls use of the server-side auto mode classifier. Claude Code 2.1.281 changed it to also apply on a direct Anthropic API connection. Its two values work as follows:

```bash
CLAUDE_CODE_AUTO_MODE_SERVER=1   # opt in to the server-side classifier
CLAUDE_CODE_AUTO_MODE_SERVER=0   # opt out
```

Opting out has a cost attached: the local classifier then counts toward usage.